The `measurement-aggregate-document` groups measurements within the Allotrope Simple Model (ASM) hierarchy given in the Field Classification Guide, which belongs to the instrument-data-to-allotrope skill of Anthropic's bio-research plugin. It contains `measurement-time`, aggregate-level metadata and an array, `measurement-document[]`, of individual measurements. Inside each measurement document are a `sample-document`, a `device-control-aggregate-document` and the measurement fields themselves.